**Q: At what moment does the cookbook's traditional chat class trigger compaction, and should I copy that timing?**

In the Claude Cookbook recipe "Session memory compaction" (Python, Anthropic SDK), `TraditionalCompactingChatSession` checks at the start of `chat()`, when the user sends a message. If the tracked token count has reached `context_limit`, which defaults to 10000 tokens, it calls `compact()` to summarize everything before the new user message. Abridged:

```python
def chat(self, user_message: str) -> tuple[str, anthropic.types.Usage]:
    if self.current_context_window_tokens >= self.context_limit:
        self.compact()  # compacts everything before the new user message
    self.messages.append({"role": "user", "content": user_message})
```

Be cautious about copying it. A code comment in the recipe labels checking at send time "NOT IDEAL!", and traditional compaction leaves the user waiting while the summary is generated.